`query_cache` is a Python dict on `SummaryIndexedVectorDB`, a class in the Claude Cookbook retrieval augmented generation (RAG) guide published July 2, 2024. It maps query text to that query's embedding. The `search` method looks there first; on a miss it embeds the query with Voyage AI's `voyage-2`, the model also used for the documents, and stores the vector. Before returning results, `search` calls `save_db()`, which writes the cache to disk.

```python
if query in self.query_cache:
    query_embedding = self.query_cache[query]
else:
    query_embedding = self.client.embed([query], model="voyage-2").embeddings[0]
    self.query_cache[query] = query_embedding
```